Marisol writes technical documentation for a small robotics company. Her week is spent hunting through folders for outdated passages, rebuilding the docs site and reading up on unfamiliar topics. A colleague suggested Claude Code, and she dismissed it because she doesn't write software.

Claude Code fits her work anyway. It is an agentic assistant, meaning one that takes actions as well as answering in text, and it runs in the terminal. Coding is where it excels, but it can help with anything a person can do from the command line, including writing docs, running builds, searching files and researching topics.

Marisol opens a terminal in the directory that holds her documentation and starts it:

```
claude
```

She can then ask it to find every page that mentions an old part name, draft replacement text and run the build.